`onRequestForLiveTranscriptReceived` is a callback of `IClosedCaptionControllerEvent` in the Zoom Meeting SDK for Windows that the host receives when someone requests transcription. Its arguments are `requester_id`, an `unsigned int`, and `bAnonymous`, a `bool`. The partner-built Zoom plugin's captions guide follows it with `onRequestLiveTranscriptionStatusChange`, which is called when the request status changes.

```cpp
virtual void onRequestForLiveTranscriptReceived(
    unsigned int requester_id,
    bool bAnonymous
) override;
virtual void onRequestLiveTranscriptionStatusChange(bool bEnabled) override;
```